A partner at an early-stage fund is reviewing her portfolio and keeps returning to two questions: what a startup might be worth, and what its exit prospects look like. She asks whether her data subscription offers anything on either subject inside Claude. PitchBook Premium, available to PitchBook clients through the Claude marketplace, lists a tool for each. The VC (venture capital) exit predictor tool is `pitchbook_get_vc_exit_predictor`, and the valuation estimates tool is `pitchbook_get_valuation_estimates`. Both are among the 23 tools that PitchBook Premium names. To get them, she visits claude.com/marketplace/plugins/pitchbook and selects "Add to Claude," which opens in a new tab.